**Q: No raw frames from Zoom's Windows SDK. Simplest test?**

Subscribe to your own video stream first. That is the test suggested by the Zoom plugin's raw video capture guide for the Zoom Windows Meeting SDK, in Anthropic's knowledge-work-plugins repository, and the reason it gives is that your own stream is easier to control. The test accompanies the guide's checklist for receiving no frames, which includes calling `StartRawRecording()` or `StartRawLiveStream()` before subscribing, using a valid user ID, making sure that the user's video is turned on, and subscribing with `RAW_DATA_TYPE_VIDEO`.